**How to take a Claude Platform OAuth app from setup to publication**

Claude Platform OAuth is a beta service in which people approve your product's requests with their Claude account. It fits when your users already have Claude and you want them to join without a new password or pay for usage through their own organization.

**Understand the registration.** An OAuth app registers your product with Anthropic and gives it a client ID. An Admin of your Claude organization creates it in the Claude Console.

**For Linked billing**, where customers pay for Claude usage through their own Claude organization:

1. Set up the app. Customers will see its name, logo and requests on the approval page.
2. Add your test customer's approver as a test user, because nobody but test users can link an app that isn't live yet.
3. Link and bill the test customer. Once the approver accepts, the browser returns from `auth.claude.com` carrying a one-time code. Your back end trades that code at `auth.claude.com` for the ID of the connection (the tie between the customer's organization and your app) and OAuth tokens, after which Anthropic can bill that organization for requests your back end makes on its behalf. To authenticate to `auth.claude.com`, the back end can present a token from any OpenID Connect issuer through Workload Identity Federation.
4. Test and publish the app.

**For Signing in with Claude**, where users register and log in with their Claude account:

1. Set up the app for sign-in.
2. Offer sign-up from your connector or sign-in from your product.
3. Publish the app for review when you want any Claude user to have access.